**Context-centric decomposition in multi-agent systems**

A multi-agent system runs several LLM instances in separate conversation contexts and coordinates them through code. Anthropic's article "Building multi-agent systems: When and how to use them," dated January 23, 2026, calls the question of how to divide work between those agents the most important design decision when adopting such an architecture. Anthropic reports that it has seen teams frequently get this choice wrong, and that the resulting coordination overhead negates the benefits of having several agents.

Two ways of dividing work are contrasted. Problem-centric decomposition splits by type of work: one agent writes features, a second writes tests, and a third reviews code. The article describes this as often counterproductive, because it creates constant coordination overhead and every handoff loses context. The agent writing tests does not know why certain implementation decisions were made, and the reviewer never saw the exploration and iteration that led to the code.

Context-centric decomposition divides work by the context each piece needs, not by the type of work, and the article rates it usually effective. Under this view, the agent that handles a feature should handle that feature's tests as well, since it already possesses the necessary context. Work should be split only when its context can be truly isolated.

The principle came from watching multi-agent systems fail. Agents split by problem type fall into what Anthropic calls a "telephone game": they pass information back and forth, and each handoff degrades its fidelity. In one experiment the article reports, agents were specialized by software development role as planner, implementer, tester and reviewer, and the subagents spent more tokens on coordination than on actual work.